**I administer our developers' setup. When someone signs in to our Enterprise Admin Console organization from Claude Code in VS Code, what happens to chats that have background work running?**

Under a change in Claude Code 2.1.336, open chats in the VS Code extension restart after a sign-in to an organization managed in Anthropic's Enterprise Admin Console. The restart does not wait for background tasks.

Because the restart goes ahead regardless, background tasks can be stopped by it. The extension reports this with a notice that names the tasks that stopped, which lets the developer see which work was cut off by the sign-in. A developer with a long background task under way should expect the chat to restart without letting that task finish first.